The platform team at an online furniture store upgraded the servers behind its order-support agents and now wants out. One developer searches for a way to run the database changes backward.

In self-hosted Claude Managed Agents, the database migration that an upgrade performs can't be reversed. Going back to the old release, the one that ran before the upgrade, therefore depends on whether that release can run on the migrated database. There are two methods:

| Method | When it applies | What happens to the data |
| --- | --- | --- |
| Redeploy the old release | It accepts the migrated database | Every record stays |
| Restore your backup | It refuses the migrated database | Everything written since the backup started is lost |

If the store has to restore, records written during the days since the upgrade disappear. The cutoff is the moment the backup began, not the moment it finished.